**Sprint planning checklist: Python SDK 1.x upgrade, then refusal fallbacks**

Scope: one Python service that calls the Claude API. Two tickets, done in order.

**Ticket A: move the Anthropic Python SDK from 0.x to 1.x**

- [ ] Size this as a major-version upgrade. It includes breaking changes, and 1.x has a new minimum Python version.
- [ ] Read `MIGRATION.md` in the `anthropic-sdk-python` repository, at `https://github.com/anthropics/anthropic-sdk-python/blob/main/MIGRATION.md`. For a jump across a major version of the package, the guide kept in the SDK's repository is the authoritative list of changes.
- [ ] Take the minimum Python version from that guide and compare it with every environment that runs the service.
- [ ] Go through the breaking changes one at a time. The guide pairs them with before/after code, so search our code for each "before" pattern.
- [ ] Use the upgrade command that the guide gives.

**Ticket B: add refusal-fallback handling**

- [ ] Open `examples/` in the same repository and find the refusal-fallback (`fallbacks`) programs.
- [ ] Review the client-side approach, in which middleware is registered and fallback state is handled.
- [ ] Review the server-side approach, which uses the `fallbacks` parameter.
- [ ] Record which of the two the service will use.
- [ ] Base the implementation on the Python example. The Ruby team's version of this feature is not our syntax reference, because an example translated from another language does not stand in for the one in our own SDK's repository.